**Q: My Claude Messages API request with a few big photos came back as a 400 with `image_dimensions_too_large`. What exactly is too large?**

The pixel dimensions are the problem. The Claude Messages API returns `image_dimensions_too_large` with HTTP status 400 when the longest side of at least one image in the request goes over the image size limit. Two values guide the fix: `paths` lists the images that caused the error, and `max_side_length_pixels` is the length that neither side may exceed. Scale each listed image down until both its width and its height fit within `max_side_length_pixels`, or take that image out of the request. Then retry.